Claude Fable 5, Fable 5.1 and Opus 5.5 were the models Optiver used with Claude Code in September, when the trading firm moved to more complex exchange connectivity components. The team also used skills from Agent Workbench, Optiver's internal AI platform. Claude reduced manual testing, found bugs and read exchanges' developer documentation. Anthropic's Optiver case study calls Fable the clearest step up: it kept going when testing hit infrastructure problems, and it followed the team's skills without the heavy harness the May pilot needed.